**Which identifier to type when regranting access**

A developer on a parking-payments app needs to repair a Google Cloud connection to Anthropic after a recheck failed. She is about to copy the number displayed on the list of connected accounts into the form.

That is the wrong value. When a refresh in the Verification Portal, where cloud accounts are linked, says "Couldn't verify access", she grants access again like this:

1. Click **Link account** on the **Linked accounts** page and enter the same account. A Google Cloud project takes the project ID, not the number that the page lists.
2. Run the setup that the portal shows.
3. Click **I've granted access**, and then click **Verify**.

The project remains linked while she does this. If clicking **Next** brings up "Account limit reached", she contacts Anthropic support and says that the account is already linked.